Internal report generation may not deserve the prioritized capacity that a customer-facing chat feature depends on. If the organization has a Priority Tier commitment on the Claude API, both kinds of Messages API request draw on it by default. The report requests can opt out and run purely on standard capacity when the `service_tier` parameter is given the value `"standard_only"`, as this Python call does. Service tiers are legacy, and commitments are closed to new purchase.

```python
import anthropic

client = anthropic.Anthropic()

message = client.messages.create(
    model="claude-opus-4-7",
    max_tokens=1024,
    messages=[{"role": "user", "content": "Draft the internal report."}],
    service_tier="standard_only",
)
```